**Starting a first scan for a payments service**

Lucía maintains a payments service spread over three repositories, two on GitHub and one on GitLab. Her admin says vulnerability scanning is switched on, and she wants to point it at her code.

She uses Claude Security, a beta capability in Claude.ai for Claude Enterprise accounts:

1. Click the Security icon in the left sidebar of claude.ai, or go to claude.ai/security.
2. Click "New project" and name it. A Project is the unit of access control and billing.
3. Add repositories. One Project takes up to eight, from GitHub or other Git providers, so her three fit.
4. For each repository, optionally set a branch, a folder scope, and excluded folders.
5. Click "Create project".

Admins decide which roles may create Projects, so Lucía's role needs that permission.